An unregistered attribution key gets special handling in the Anthropic Sandbox Runtime. An attribution key is the value that sandbox violations are stored under, and the carriers of that key are writable from inside the sandbox. When a key appears that no invocation of the current process registered, it is reported in sanitized form and cut to the key length of 100 characters.